**I assumed citations in the Claude API were one switch for the whole request. I enabled them on my first document, added a second, and got an error. What's wrong?**

That switch doesn't exist: the Claude API has no request-wide setting for citations, the feature that returns quotes from your documents along with Claude's answer. The setting lives on each document block, the block that carries a PDF or plain-text document. When some of your blocks have citations enabled and others don't, the API responds with an error, which is what you hit.

Fix it by adding the same field to every document block in the request. In Python, that field is:

```python
"citations": {"enabled": True}
```

With a returns policy and a warranty in one request, both blocks need it.